**Fixing leftover text in Claude Code's fullscreen mode**

Old scraps of text that linger on screen, or text drawn in the wrong spot, can appear in Claude Code's fullscreen rendering. The remedy is to replace incremental updates with a complete redraw of each frame. On Windows, background sessions and agent view already get this treatment without any setup. In other cases, enable it by setting `CLAUDE_CODE_ALT_SCREEN_FULL_REPAINT` to `1`, as in this PowerShell session:

```powershell
$env:CLAUDE_CODE_ALT_SCREEN_FULL_REPAINT = "1"
claude
```